**Q: I've written Python for years and I'm wary of needless wrappers. If the MCP Python SDK already gives me a client session, why would I put my own class around it?**

The reason is resource cleanup. The client session in the Model Context Protocol (MCP) Python SDK handles the low-level communication with an MCP server, but it requires careful cleanup of its resources when your program shuts down.

Wrapping the session in a custom client class lets that class manage the cleanup automatically. This is the approach in the Claude Academy course "Claude with Amazon Bedrock", where a custom MCP Client class holds the session. The session still does the communication work, while the wrapper takes care of cleanup at shutdown and makes the session easier to use.